**Reconciliation note: why a spend report undercounted server-side fallback requests**

*Finding.* A weekly report for a `claude-fable-5` workload on the Claude API showed fewer tokens than were billed. The workload uses server-side fallback, the beta feature (header `server-side-fallback-2026-07-01`) that retries a refused request on another model and returns one response.

*Ruled out.* A surcharge wasn't the cause. Server-side fallback has no extra charge, and every billable attempt costs what the model that ran it normally costs.

*Cause.* The report stored only `usage.input_tokens` and `usage.output_tokens`. Those top-level numbers belong to the single attempt whose message came back, and tokens from different models are never added into them. Earlier attempts were therefore missing from the report. Some of them had declined partway through their output. Because the calls were non-streaming, that partial text never appeared in the response, yet it was billed.

*Fix.* The report now writes one row for each entry of `usage.iterations`, the per-attempt record. This Python function takes the response parsed from JSON:

```python
def attempt_rows(response):
    return [
        {
            "model": attempt["model"],
            "type": attempt["type"],
            "input": attempt["input_tokens"],
            "output": attempt["output_tokens"],
            "cache_read": attempt["cache_read_input_tokens"],
            "cache_write": attempt["cache_creation_input_tokens"],
        }
        for attempt in response["usage"]["iterations"]
    ]
```

Every entry identifies its model and type and holds four token counts for that attempt alone, so each row can be matched to the right model's prices.

*Remaining caution.* A row isn't proof of a charge, since declined attempts report tokens whether or not they're billed. For an attempt that declined before writing anything, the report also needs `trigger.category` from the `fallback` block after that attempt, to compare with the billed categories.